**Could I just paste the new connect token into a file with my editor? This is a Docker Compose MCP tunnel for Claude Enterprise where we're fixing the ID.**

Use the install command instead, because it sets the mode to `0400` and both owner and group to `65532` as it writes. Run it from the deployment directory:

```bash
(
  sudo -v && printf 'Connect token: ' && read -rs TOKEN; echo
  [ -n "$TOKEN" ] && printf %s "$TOKEN" |
    sudo install -m 0400 -o 65532 -g 65532 /dev/stdin data/connect-token &&
    sudo ls -l data/connect-token
)
```

The token lands in `data/connect-token`. Check the listing at the end: it should show the current time and a size greater than zero. Skip this where the connect token is already on the correct tunnel's page, and on an added host, wait until a later correction step calls for it.